**Design note: plugin adoption by RBAC group**

*Goal.* A dashboard shows plugin installs and invocations for each RBAC group in the organization, using the Claude API's beta endpoint `GET /v1/organizations/analytics/plugins` and a key scoped to `read:analytics`.

*Overview query.* The main table groups by `rbac_group_id`, one of three dimensions that `group_by[]` supports, the others being `product` and `user_id`:

```http
GET /v1/organizations/analytics/plugins?starting_date=2026-03-01&ending_date=2026-04-01&group_by[]=rbac_group_id
```

The group id arrives as an additional field on each row, and the job pages through results with `next_page`.

*No shares of a whole.* Attribution follows membership at the time of usage: a user is attributed to every group they held at any point during each covered UTC day. A member of two groups, or one who changed groups partway through a day, shows up under both. The rows are therefore not an exclusive partition and can add up to more than the organization-level totals. The dashboard takes its organization total from an ungrouped request and never from the sum of group rows.

*Drill-down filters.* Selecting a group sends `filter[]=rbac_group_id:{id}`. The id may be the tagged form (`rbac_group_...`), which appears in responses and in the spend-limits API, or a bare group UUID, and matching uses the same any-point-in-the-day rule. Selecting a member sends the tagged `user_...` id as emitted in responses. The plugin selector relies on `plugin_name` matching without regard to case.

*Product selector.* Plugin attribution exists for only three surfaces, so the options are `claude_code`, `cowork` and `chat_cowork_unified`. The last one, Chat and Cowork unified (Cowork's features inside claude.ai chat), is offered only where that feature is available, since the filter accepts the value nowhere else.